**Q: What does "Diligence" mean in the AI Fluency course? Is it just proofreading?**

The meaning is broader than that. In "AI Fluency: Framework and foundations," the Claude Academy course built on the 4D framework (Delegation, Description, Discernment, and Diligence), Diligence means taking responsibility for AI-assisted work. You practice it in three forms: Creation Diligence, Transparency Diligence, and Deployment Diligence. The course includes an AI diligence statement of its own, which discloses how Claude 3.7 assisted the human authors, says that they maintain responsibility for the content, and is made in the spirit of transparency that the AI Fluency Framework advocates.